A screenwriting assistant gains an "entire first act" button, and the developer sets `max_tokens` to 40,000 on a plain `client.messages.create()` call. An exception appears, and the handler that checks for `Anthropic.APIError` doesn't match it.

The Anthropic TypeScript SDK refused to send the request. It uses `max_tokens` to estimate how long a non-streaming Messages request could run, and any value above 21,333 gives an estimate over 10 minutes. With no `timeout` set, it throws an `AnthropicError`, the parent class of `APIError`.

Three fixes exist. Streaming is the recommended one:

```typescript
const stream = client.messages.stream({
  max_tokens: 40000,
  messages: [{ role: "user", content: "Write act one." }],
  model: "claude-opus-5-6"
});
const message = await stream.finalMessage();
```

Reducing `max_tokens` to 21,333 or less also works. Setting any `timeout` disables the check, and is for cases where neither other fix is possible.